Activation keeps failing for a fleet maintenance software team connecting an Amazon S3 bucket to Claude. Comparing notes, they find that the developer registered the region where their application servers run, while the cloud engineer created the bucket in another region.

That mismatch is enough to cause the failure. For customer-owned storage in Enterprise Frontier Safeguards (EFS, in beta), you register an External Storage, Anthropic's record of your bucket, through the Admin API. The `region` field of its `provider_config`, such as `"region": "us-east-1"`, names the AWS region that the bucket is in. When the bucket isn't in the region given, activating the bucket fails.

The value has a second constraint: it must be one of the regions that Anthropic supports. Both people should agree on a single supported region and use it for the bucket and the registration alike.